**What is Jitter, the thing with a connector in the Claude marketplace? I've never heard of it.**

Jitter is a motion design platform, meaning a tool for making animated visuals. Its listing in the Claude marketplace describes its users as creative, brand and marketing teams, and names five kinds of output that they produce with it at scale: social content, ad campaigns, product videos, animated graphics and UI animations. That description is the listing's own account of the product. The connector offered alongside it lets Claude work inside a user's Jitter files, so a team that already animates in Jitter can ask Claude to create or change work there.